**A logger that reads the right header on each endpoint**

For every request that the Claude API refuses in linked billing, a beta feature of Claude Platform OAuth, keep two items: the unabridged `error.message` and the request ID. Finding the ID depends on where the request went. Calls to `/v1/messages` return it in `request-id`. Calls to `/v1/chat/completions` put it in `x-request-id`, apart from one case: when an access token is rejected with a `401`, the error has the `/v1/messages` shape and uses `request-id` regardless of the endpoint.